Making a new skill or passing one to colleagues is off by default when a Claude Enterprise organization runs under the HIPAA configuration, and the Business Associate Agreement (BAA) leaves these actions uncovered even once enabled. An Owner unlocks each in **Organization settings > Plugins & skills**, "Policy" tab: group sharing through **Share with groups**, sharing with a single member or everyone through skill sharing, and skill creation in Claude and Cowork through **Skills** together with **User-created skills**. Having Claude watch the screen to learn a skill, Cowork's Record a skill feature, can't be turned on.